Two services at a furniture retailer give Claude the same delivery-slot tool. One calls `client.beta().messages()` and the other calls `client.messages()`. A Java developer wants a single helper that turns Claude's tool call into a `SlotQuery` object for both, but the line that compiles in the first service fails in the second.

The two endpoints of the Anthropic Java SDK return different block classes, and they expose tool input differently. The beta `BetaToolUseBlock` has `.input(MyInput.class)`, which returns the typed object directly. The non-beta `ToolUseBlock` has no `.input()` at all and is read through `._input().convert(...)`. The helper therefore needs one method for each block type.

```java
record SlotQuery(String postcode) {}

SlotQuery fromBeta = betaBlock.input(SlotQuery.class);
SlotQuery fromNonBeta = block._input().convert(SlotQuery.class);
```

For the non-beta conversion, the class must be a record or have `@JsonProperty` on its fields.